**Who handles what once Claude in Amazon Bedrock is running**

Much of the operational side of Claude in Amazon Bedrock, the service behind the `bedrock-mantle` endpoint, leads to AWS. Four areas show the pattern: throughput, data handling, logs and support.

Throughput has two kinds of limit. Tokens per minute (TPM) measures volume, and the default quota is 2 million input TPM. A customer can ask for as much as 5 million input TPM and 500,000 output TPM with no additional Anthropic approval. Requests per minute (RPM) is a separate limit that AWS enforces on the Bedrock side, and AWS Support is the contact for changing it.

Data handling and retention fall under Amazon Bedrock's governance. A developer who wants the details should read "Data protection in Amazon Bedrock" in the AWS documentation.

Logs go to two AWS services, CloudWatch and CloudTrail. Anthropic's recommendation is to hold activity logs for a rolling period of 30 days or longer. The purpose is twofold: seeing how the service is used, and having records to examine when something may have gone wrong.

Support also runs through AWS. The two channels are AWS Support and the customer's AWS account team. A support request should carry the AWS account ID and the `request-id` value from every failed API response it concerns, which gives an application a practical reason to record that value whenever a call fails.